**Q: Modeling Claude Tag in our database. I have tables for workspaces and channels; should I add one for the Enterprise Grid and fetch it from the API?**

There is nothing to fetch. A Slack Enterprise Grid groups several workspaces under one company, but the Claude Tag API (beta, for Claude Enterprise organizations only) doesn't treat the Grid as a resource and assigns it no ID. Channels that are set up get `slch_` IDs and workspaces get `slws_` IDs, and the Grid has no equivalent. Slack does give the Grid an identifier, its org ID, which starts with `E`. That value belongs to Slack, though you may see it as the `slack.workspace_id` of a channel shared with the whole Grid.